Maren runs the office of a small landscaping firm that keeps its job records in Workiom. She wants a simple page where crew leaders can see those records and update them, and she asks whether Claude has an add-on for building such a thing.

The Claude marketplace lists a plugin named Workiom, at claude.com/marketplace/plugins/workiom. According to its listing, it is for building and publishing Workiom vibe apps. A vibe app is a self-contained page that runs inside a Workiom workspace and both reads and writes that workspace's lists.

The listing also says how the page reaches the data: it uses the viewer's own session. When a crew leader opens Maren's page, the reading and writing happen through that crew leader's session. To get the plugin, Maren opens the listing and selects "Add to Claude".